**Review checklist for a docx-js script: typed shortcuts and their replacements**

docx-js is the `docx` npm package that Anthropic's docx skill uses to create Word documents. Many of the gotchas the skill lists involve imitating a Word feature with characters or leaving a property unset. A reviewer can go through a script with these checks.

**Characters standing in for structure**
- A literal `•` should be replaced by a `numbering` config with `LevelFormat.BULLET`.
- A `\n` should never appear; separate `Paragraph` elements do that job.
- Strings of `.` or padding spaces should give way to a `PositionalTab` inside a `TextRun`, set with `alignment: PositionalTabAlignment.RIGHT` and `leader: PositionalTabLeader.DOT`. This covers dot leaders and right-aligned text on the same line.
- A table used as a horizontal rule should become a paragraph bottom border.

**Elements with a requirement**
- Every `ImageRun` needs `type:`, for example `"png"` or `"jpg"`.
- Every `PageBreak` must be inside a `Paragraph`.

**Headings**
- Each level in use, whether `title`, `heading1`, `heading2` or deeper, has an entry in `styles.default`.
- Each entry names its own font, including when the document has a default font.
- Each entry gives `before` and `after` spacing, including when the value is 0, and sets `keepNext`. The built-in styles supply none of these.

The skill's model entry looks like this:

```js
heading1: { run: { font: "Arial", size: 32, bold: true }, paragraph: { spacing: { before: 240, after: 120 }, keepNext: true } }
```

**Table of contents**
- Headings use the built-in `HeadingLevel.*`.
- Any custom heading style has `outlineLevel` set, since it will otherwise not appear in the table of contents.